Delivering events into a Managed Agents session from Rust means making a `POST` request to `/v1/sessions/{session_id}/events`, and the awaited result has the type `BetaManagedAgentsSendSessionEvents`. In the Anthropic Rust SDK this is a beta operation on the session's events sub-resource. The call is `client.beta().sessions().events().send`, and the argument it takes is an `EventSendParams` value.

```rust
// send_params is an EventSendParams
client.beta().sessions().events().send(send_params).await
```